A podcast producer who codes wants her Linux bot to capture the sound of a remote panel, both as one combined track and tied to individual guests. The Zoom plugin's Linux Video SDK example, "Session Join Pattern", declares two callbacks in `BotDelegate` under the comment "Audio raw data (optional)":

```cpp
virtual void onMixedAudioRawDataReceived(AudioRawData* data_) override;
virtual void onOneWayAudioRawDataReceived(AudioRawData* data_, 
                                         IZoomVideoSDKUser* pUser) override;
```

Each receives an `AudioRawData*`. The mixed callback gets nothing else, whereas the one-way callback also receives an `IZoomVideoSDKUser*`, which gives her a user alongside the audio. The example's `onSessionJoin()` calls `audio->subscribe()` after starting audio, a step it also labels optional. A third callback, for share audio, appears only as an empty stub, so the example does nothing with that data:

```cpp
virtual void onShareAudioRawDataReceived(AudioRawData*) override {}
```